**What the default-off telemetry in Claude Code depends on**

On third-party providers, Claude Code leaves metrics, error reports and `/feedback` reports off by default, and the condition is that the provider's own environment variable is set to 1. For Amazon Bedrock the variable is `CLAUDE_CODE_USE_BEDROCK`, while Microsoft Foundry needs `CLAUDE_CODE_USE_FOUNDRY`. Google Cloud's Agent Platform uses `CLAUDE_CODE_USE_VERTEX`, and Claude Platform on AWS uses `CLAUDE_CODE_USE_ANTHROPIC_AWS`.

```bash
export CLAUDE_CODE_USE_VERTEX=1
```

One exception concerns metrics alone: they start enabled when the host platform has set `CLAUDE_CODE_PROVIDER_MANAGED_BY_HOST`.